**Reviewer's briefing: what `shopping_agent_sdk` exposes and how it is checked**

This briefing covers `shopping_agent_sdk`, the package in Anthropic's `anthropics/commerce-agents` repository that runs the shopping agent on the Claude Agent SDK, which in turn starts the Claude Code CLI.

**Tool surface.** The tools are the contracts in `shopping_agent.tools.registry`. All of them except `load_skill` are registered by `shopping_tools.py`, descriptions and schemas included, and each call passes through `ShoppingToolExecutor`. The options use `permission_mode="dontAsk"` with an allow-list of those names. Apart from `Skill`, no built-in tool is mounted.

**Context and input.** `make_options`, the function that builds the options, prevents the CLI from picking up any `CLAUDE.md` located above the working directory. It also sets `verbatim_prompts` and disables file mentions, so user text goes from the CLI to the model unchanged.

**What gets installed.** `scripts/install.sh` brings in the package with its dependencies, and the `claude-agent-sdk` package bundles the CLI.

**Credentials and platform.** Two credential options exist: the `ANTHROPIC_API_KEY` variable, or an already authenticated Claude Code installation. Platform selection is left to the CLI's environment, and `docs/deployment.md` covers other platforms.

**Verification.** A reviewer can exercise the tools without any credentials:

```bash
pytest shopping-agent/runtime-agent-sdk/tests
```

The suite invokes the registered tools in-process. It also compares the tool surface that the package registers with `shopping_agent.tools.registry`, so this runtime cannot fall behind the core definition of the agent.